A developer of a podcast-transcript summarizer has sketched a background timer. It would swap the worker's cloud identity token for an Anthropic one, cache the result, and renew it so that overnight batches don't stall halfway through.

With Workload Identity Federation, which lets a workload reach the Claude API using a JWT from its own identity provider, the Anthropic SDK already does this work. The application builds its client without an API key and makes calls the usual way. The SDK attaches the federated access token to every request and repeats the exchange ahead of expiry, so the timer can be deleted.

Making the token-exchange HTTP request by hand, `POST /v1/oauth/token`, is for two cases: debugging, and a language that has no SDK support. A summarizer written in Python falls in neither during normal operation.